Four to five engineering sprints that fine-tuning used to require were eliminated, QA (quality assurance) processes became automated, and an ML pipeline that once needed multiple specialists can be managed by one engineer. Anthropic attributes these changes to Claude, used through Amazon Bedrock, in its case study of Aura Intelligence. The case study says the efficiency lets Aura serve more clients while keeping its lean startup structure.